A sneaker reseller's in-chat gallery looks right in light mode, where a blending effect is applied to the product photos. A customer who uses dark mode reports that the shoes have disappeared.

The gallery is an MCP-app widget with `mix-blend-mode: multiply` on its thumbnails. Anthropic's `build-mcp-app` skill, part of the `mcp-server-dev` plugin, notes that multiply makes images vanish in dark mode, and its CSS resets the blend mode there:

```css
:root.dark .thumb { mix-blend-mode: normal; } /* multiply → images vanish in dark */
```

The selector depends on a `dark` class on the root element. In the skill's pattern, the widget sets that class from the host context, `ctx`, whenever the host's theme is dark:

```js
document.documentElement.classList.toggle("dark", ctx?.theme === "dark");
```

With both lines in place, elements of class `thumb` use normal blending in dark mode.